**No formulas until the template is understood**

A leveraged buyout template in Excel may have an unclear layout, an ambiguous calculation method or vague requirements. In such cases the instruction to Claude is to ask the user before proceeding. Two other tasks come ahead of any formula: studying how the template is organized, and confirming the key assumptions. Filling in cells is allowed "ONLY AFTER understanding the template." This ordering is set by the lbo-model skill, which Anthropic publishes in the model-builder agent plugin of its financial-services GitHub repository.